A debug log from a wine-list recommendation service, pasted into a shared chat, turns out to contain a full JWT. It's the token the back end sends to Anthropic's authorization server, and the team asks how long it could be misused.

In Linked billing (beta), that token is a client assertion: the developer's identity provider issues it, and it proves that a request to `auth.claude.com` comes from the app. Anyone who intercepts one can use it until it expires, so the exposure lasts as long as the lifetime the provider gave it.

For that reason, the team should have the provider issue assertions with short lifetimes. The lifetime should stay within the issuer's maximum lifetime, which defaults to 1 hour, and a shorter one narrows the window after a leak like this.